**From a list of model strings to the rules behind them**

Claude Opus 5.5 goes by `claude-opus-5-5` on the Claude API and Microsoft Foundry, `anthropic.claude-opus-5-5` on Amazon Bedrock, and `global.anthropic.claude-opus-5-5` on Amazon Bedrock (bedrock-runtime). Knowing these strings doesn't tell a developer what an alias is or how a pinned snapshot behaves. For an account of how model IDs, aliases, and pinned snapshots work, Claude Platform has a dedicated page named "Model IDs and versioning", reachable at https://platform.claude.com/docs/en/about-claude/models/model-ids-and-versions.